**Two engineers discuss shrinking an eval**

Noor maintains an eval for a Claude-based summarizer and plans to rerun it after every prompt revision. Her estimate for a full run has been rejected as too high.

**Noor:** What can I change?

**Teo:** You have three levers. Move the judge, the model that grades outputs, to a cheaper model. Cache more aggressively. Or cut the inputs down to the discriminating cases.

**Noor:** I'd cut. Do I sample at random?

**Teo:** Rank them by signal, using the small pilot run you already did. Signal here is score variance across reps, distance from the median, and judge disagreement. Keep the top K. A case that always passes or always fails won't tell you anything from one round to the next.

**Noor:** So the dropped cases never run again?

**Teo:** They do. The K cases run in every iteration round. The full set runs once on your baseline and once more on the winner at the end, as confirmation.

**Noor:** Then I could chart round three's score against the full baseline score.

**Teo:** That comparison is invalid. The trimmed set and the full set are different populations, and they never belong in the same comparison.

**Noor:** Does my old estimate still stand as a ceiling?

**Teo:** Redo it. An estimate covers only the case count and rep count written in its formula, and you've just changed the case count. Present the new one for approval, and after the full run completes, overwrite the projected cost with what you measured.